Before running a large export, an infrastructure engineer named Ingrid must size the scratch disk on the worker that unpacks Artifact archives one at a time. She has been guessing from the biggest archive seen so far.

The Compliance API's Download Code Artifact Content endpoint has fixed bounds for a ZIP archive of a version's files, requested with `multi_file_format=zip`. In the archive's index, `files.json`, the `files` list (included files) and the `omitted_files` list (the version's files left out) together name at most 21,000 files. None of them is over 32 MiB. The `size_bytes` values of the entries in `files` add up to at most 1 GiB.

Because `size_bytes` in `files` is measured before compression, the 1 GiB total describes the unpacked files. Ingrid can plan disk space around that figure and let her index parser handle up to 21,000 entries.